**Picking the model for one Claude Tag Slack channel in Terraform: what goes in the field?**

The field is `settings.model` on the `anthropic_beta_claude_tag_slack_channel` resource of the Anthropic Terraform provider. It is a string naming the model that Claude uses, and it takes either of two forms: the identifier of a model, or the name of a model line. In both cases the value has to be something your organization is entitled to for Claude Tag.

Null clears the setting, after which the channel inherits its model. Terraform also clears a stored `model` that `settings` leaves out, and the old value cannot be restored. The read-only `sources.model` attribute reports which settings level the model comes from.